`external_key_in_workspace_policy` and `sandbox_egress_restricted` are the two endpoint-specific error codes of Update External Key, the beta Claude API endpoint that partially updates an organization's CMEK config. The first comes with HTTP status 400 and the second with HTTP status 403. Each code is the value of `error.details.error_code` in the response body. The endpoint can also return the general HTTP errors that any method can return.